A wedding photographer sent off his paperwork for a set of images last week and wants to sue a venue that reposted them right away. His attorney has to tell him whether a pending application is enough. The infringement-triage skill in the ip-legal plugin of anthropics/claude-for-legal addresses this in its copyright mode. Under 17 U.S.C. § 411, registration (or preregistration) is a precondition to filing an infringement action in US federal court. The skill cites *Fourth Estate Public Benefit Corp. v. Wall-Street.com, LLC*, 586 U.S. 296 (2019), for the rule that registration means actually issued, not just applied for. It tells Claude to flag the registration status and, if the work is not registered, to flag the practical bar on filing. Unless he holds a preregistration, the photographer's application alone would draw that flag for his attorney's review.